**Where does a self-hosted Claude Managed Agents server send its model calls, and what are my alternatives?**

Out of the box, it calls the Claude API. The `inference.provider` setting chooses the destination, and each value has its own credential:

| Value | Destination | Credential |
| --- | --- | --- |
| `anthropic` (default) | The Claude API | `ANTHROPIC_API_KEY` |
| `bedrock` | Amazon Bedrock | Your AWS credential |
| `vertex` | Claude Models on Google Cloud (Google managed) | Google Application Default Credentials |
| `foundry` | Microsoft Foundry | A Foundry API key, or Microsoft Entra ID |
| `gateway` | A model gateway that you run | A key or token that your gateway accepts |

If you never set `inference.provider`, the server uses `anthropic` and authenticates with `ANTHROPIC_API_KEY`.